Some Claude models are open only to organizations that Anthropic has verified. An organization that wants one starts by finding the Anthropic verification program covering its use case, such as the Cyber Verification Program, and applying to it. This restriction is called limited access or limited availability, and it applies to Claude Mythos 5, Claude Mythos 5.1 and Claude Mythos 5.2.